A reachability and shape check, with no pull of business data, is what happens when a plant names a supported system during setup. The aim is to learn whether the connection is live and what really comes back for this particular account. Only four connectors qualify for it: Autodesk Fusion, Infor M3, Oracle NetSuite and Microsoft 365. The check is part of the Systems step in the `onboarding` skill of the Claude for Manufacturing plugin.